Emailing zip files named "final" and "final-v2" is how a wedding-planning app's team passes around the instructions that teach Claude to build vendor timelines. Last week a paragraph about venue setup vanished. No one knows who removed it, no one looked at the edit beforehand, and the older wording is buried in somebody's inbox.

Those instructions form an Agent Skill, a directory containing `SKILL.md` and any bundled files. Enterprises should store Skill directories in Git, which answers each of the team's three complaints:

- **History tracking** shows what changed in the Skill over time.
- **Code review through pull requests** puts an edit in front of a colleague before it is accepted.
- **Rollback capability** brings back an earlier state when a change turns out badly.

The developer commits the directory as one Git-tracked folder and sends every later edit through a pull request.